**Briefing for advisors: what alts-brief settles by rule and what it brings to you**

Claude for Financial Advisors is an Anthropic plugin for Claude Cowork. Its alts-brief skill assembles a household's alternative investments from iCapital, Addepar and CAIS, and much of the reconciliation follows fixed rules that need no input from you.

Matching funds across sources is one such rule. Two positions share a row only when their names match once case, spacing and punctuation are set aside, the fund number or series is the same, and the share class is the same or neither states one. The test is strict because a wrong merge would place one fund's figures under another's name. A pair that passes is merged without a confirmation request, and names that differ by more than a near-match are treated as separate funds with no question raised.

Choosing among figures for a shared fund is also rule-driven, and it never depends on which platform supplied the number, since none outranks another. Field by field, the order runs as follows. A field that only one platform returns comes from that platform. Figures with different as-of dates resolve to the latest. Figures that agree at the same date are written once and labeled with every platform. Figures that disagree at the same date are a genuine conflict. Of these four cases, only the last stops the brief and waits for your answer.

You may also be told that a connector can be enabled in the current chat. The skill instructs Claude to read the `enabledInChat` value in `ListConnectors` entries rather than `connected`. An entry showing `connected: true` with `enabledInChat: false` is authenticated but switched off for that chat, so it is not reported as unconnected. A missing or `null` `connected` value is treated as unknown rather than disconnected.